The inventory-planner skill in Anthropic's small-business plugin has five reference files:

- `reference/data_sources.md` covers Shopify, Square, NetSuite and the CSV path, with required fields.
- `reference/velocity_and_reorder.md` covers the 7/28-day math, distortion handling and reorder sizing.
- `reference/seasonality.md` covers when to adjust, when to ask, and how to say which was done.
- `reference/po_drafting.md` covers purchase order structure and vendor email drafting.
- `reference/gotchas.md` covers the mistakes that stock out a bestseller or bury cash in a pallet.